**Q: I'd like Claude to actually wait for an MCP task to finish in my Claude Code terminal session. I assumed there's one switch that makes it wait forever. Is there?**

There is a switch, but on its own it doesn't guarantee an unlimited wait. Setting the environment variable `CLAUDE_CODE_DISABLE_MCP_TASK_BACKGROUND` to `1` makes Claude wait for an MCP task's result in an interactive terminal session. It needs Claude Code v2.1.304 or later.

```bash
export CLAUDE_CODE_DISABLE_MCP_TASK_BACKGROUND=1
claude
```

The catch is automatic backgrounding. As long as that feature is on, it still sends the call to the background once two minutes have passed, which is the default.